The `estimated_tokens` field, added to `thinking_delta` events by the Claude API's `thinking-token-count-2026-05-13` beta header, tells a streaming client approximately how many reasoning tokens Claude has used since the last estimate. The timing of these estimates is uneven: the interval between one and the next is irregular. For that reason, a gap between two estimates isn't evidence that the response has stalled, and an app shouldn't report a hang on the basis of that gap.